**What data is visible to code that Claude runs during file analysis in Chat?**

In Claude Desktop on third-party (3P), the advanced file analysis sandbox, where Chat runs code, sees:

- the conversation's attached files (read-only)
- its scratch directory (writable)
- its own transcript and saved tool results, such as connector results (read-only)
- the memory the conversation uses (read-only)
- reference material bundled by the app (read-only)
- the project's folders, for a conversation inside a project (read-only)

Other user folders and other sessions' working directories and transcripts aren't visible. One caveat applies: the conversation's own transcript and saved tool results can include text that Claude read from the user's other chats and tasks, so that text can be visible in the sandbox.